**Q: I used `--format pretty` with `ant`, expecting nicely indented JSON, and my JSON parser choked on it. What went wrong?**

The name is misleading if you're used to "pretty-printed JSON." In the Claude API's `ant` CLI, `pretty` is a display format for people: it draws a box around the response, and what it prints isn't JSON. For indented JSON, choose `json` or `auto`, since both produce it.

```bash
ant models retrieve --model-id claude-opus-5-6 --format json
```

The `--format` flag accepts seven values in total: `auto`, `json`, `jsonl`, `yaml`, `pretty`, `raw` and `explore`. Keep `pretty` for reading a response on screen, and switch to `json` when another program has to parse that response.